**Q: How does the Claude API know to carry on after a paused server-tool turn if I don't tell it anything new?**

**A:** It looks at the end of the conversation. A response with `stop_reason: "pause_turn"` means the server-side loop for tools like web search reached its iteration limit. When you send that response back, the API detects the trailing `server_tool_use` block and resumes automatically.

So there are two steps: add the content, unmodified, as an assistant message, then repeat the request. In Python:

```python
messages.append({"role": "assistant", "content": response.content})
response = client.messages.create(
    model="claude-opus-5-6", max_tokens=16000, messages=messages, tools=tools
)
```

Do not add a user message such as "Continue." Once a response has a `container`, also pass the last `container.id` as `container`, and limit how many times you resume.